**I'm following the Claude Academy MCP example app, and I'm curious: when I start typing something like "@report.pdf", where do the suggested file names come from? Are they hardcoded in the client?**

They come from the MCP (Model Context Protocol) server. In the Claude Academy example application, referencing a document with "@" means the code needs a list of document names to fill the autocomplete. To get that list, the MCP client reads a resource, which is data the server exposes for the client to fetch. The resource in this case is `docs://documents`. The client reads `docs://documents` from the MCP server and returns the document names to the application code, and the code uses those names as the autocomplete suggestions.